**We want to show what traffic "would have been" without the outage, but we can't really measure it. How does the claude-tag-oncall plugin have Claude handle that on a chart?**

The plugin's charts reference requires every volume graph (one metric over time) to carry a comparator, and it allows two forms. One is the same weekday of a pre-incident reference week, drawn as a dashed grey overlay. The other is a counterfactual band showing "what it would have been", used where one can be computed. For your case, a band that cannot be measured gets a conservative floor and an "at least" label. The reference rules out giving it a point estimate dressed as a measurement.